Users should not have to retype what they have already written, and Anthropic's `product-legal` plugin (claude-for-legal repository) shapes its setup questions around that aim. When an answer would run past one sentence, Claude's default wording is set as "Paste a link or a doc, or give me the short version." Material likely to exist in writing includes handbooks, style guides, playbooks, escalation matrices, jurisdiction lists, matter portfolios and company descriptions. The rule belongs to the interview pacing guidance in the plugin's cold-start-interview skill.